A Priority Tier capacity commitment is an agreed number of input and output tokens per minute, for a specific model version and duration, that gives Claude API requests prioritized handling. Anthropic no longer offers these commitments for purchase. Holders of an existing commitment continue using Priority Tier through the contract end date. For anyone else who needs guaranteed capacity, the route is Anthropic sales at https://claude.com/contact-sales.